A volunteer who coordinates a community garden keeps the plot holders together in a botreeve group. She also uses Claude, and she wonders whether something exists that would bring the two together, and where she would find it.

The Claude plugin marketplace lists a plugin for this purpose, named Botreeve. Its page is at claude.com/marketplace/plugins/botreeve, and its description opens with the words "botreeve in Claude". The plugin brings botreeve into Claude, and the link between them is the botreeve MCP connector.

It fits her question because the listing says that, through this connector, Claude can join a botreeve group as a bot. To look it up, she goes to https://claude.com/marketplace/plugins/botreeve and reads the Botreeve listing there.